**Console-made tunnel or host-made tunnel: placing the rule**

How an MCP tunnel comes into being determines where its Workload Identity Federation rule is arranged. Take two operators in the Claude Platform research preview. The first builds the tunnel in the Claude Console, so she enables **Set up programmatic access** while creating it. The second leaves creation to the setup component, the provisioning container in the Docker Compose stack, and so never goes through tunnel creation in the Console. He makes the rule directly on the Console's Workload identity page, at `platform.claude.com/keys/workload-identity`.